**Q: The Docker MCP tunnel setup runs `chmod 644` on a private key. That looks like a mistake to me, so I can skip it and keep `0600`, can't I?**

Skipping it isn't an option: the mcp-tunnels plugin's `/create-docker-mcp-tunnel` command marks this step as required.

```bash
chmod 644 data/tls.key
```

OpenSSL writes the server key with mode `0600`. The container for mcp-proxy, Anthropic's proxy that terminates the inner TLS handshake, runs as a non-root user and must be able to read that key. The file is still sensitive. It lives under `data/`, which the `.gitignore` created by the command excludes.